To find out whether financial statements are consistent, complete, and ready for audit, a firm can use an agent template that Anthropic built for that review. Its name is Statement auditor. Anthropic's guide to Claude for the financial industry lists it under finance and operations among ten pre-built agent reference architectures, together with General ledger reconciler, KYC screener, Month-end closer, and Valuation reviewer.